An application built on the Claude Agent SDK may need to put files back the way they were after the agent has changed them, for example after a refactor goes wrong. This works when the SDK has saved a copy of each file before altering it. The feature that makes those copies is called file checkpointing. It covers changes made with the Write, Edit, and NotebookEdit tools, and once it is switched on, the app can return tracked files to any earlier state of the agent session.